The server certificate belongs to the proxy, and the tunnel token belongs to cloudflared, in Claude Platform's MCP tunnels (research preview). The proxy, Anthropic's routing container, presents the certificate during inner TLS, its handshake with Anthropic's back end. A CA registered on the tunnel must have signed it. cloudflared, the connector container, uses the token to authenticate its outbound connection. The two-container stack needs both credentials at runtime.